A newsroom's background research assistant follows long chains of searches, and its input token counts keep climbing. An editor asks for measured evidence before engineers change the design.

The relevant Claude Platform feature is programmatic tool calling, which lets Claude call tools from code in a code execution container and filter results before they enter the context window. On BrowseComp and DeepSearchQA, agentic search benchmarks that test multistep web research and complex information retrieval, adding it on top of basic search tools improved performance by an average of 11 percent while using 24 percent fewer input tokens.

Those figures come from the benchmarks, not from the newsroom's workload. To try the feature, the engineers add the code execution tool at `code_execution_20260120` or later, set `allowed_callers: ["code_execution_20260120"]` on their search tool, and choose a supported model such as `claude-opus-5-6`.